Lena's first draft of a request for a customer verification link packs the JSON with the customer's name, email address and profile ID, because she guessed that the server would want them. Her reviewer asks what the body actually needs.

In the Claude API's beta user profiles API, the Create Action URL endpoint has a single body parameter: `action`, of type `BetaUserProfileAction`. It states the action that the person who opens the URL takes. The customer is identified elsewhere, by the user profile ID (`uprof_...`) in the path `POST /v1/user_profiles/{user_profile_id}/action_urls`. Lena can cut her body down to this:

```json
{
  "action": {
    "type": "enroll_end_user"
  }
}
```

Here `action` is an object with a `type` field, and `enroll_end_user` means that the end user whom the profile represents enrolls in a program.